File names can collide if a Python script trusts the name that the Claude Enterprise Plugins API suggests for a plugin archive. That name, sent in `Content-Disposition`, comes from the plugin's name and is not unique. Combining both IDs, as in `f"{plugin_id}_{version_id}.zip"`, keeps each file distinct. Pass that string to `stream_to_file` on the response, with `version_id` holding a real version ID and not `latest`. The SDK call that opens the response is `versions.with_streaming_response.download`:

```python
with client.organization.plugins.versions.with_streaming_response.download(
    version_id, plugin_id=plugin_id
) as response:
    response.stream_to_file(f"{plugin_id}_{version_id}.zip")
```